The `create` command of the Claude API memory tool asks your application to write a new file. Its input carries two fields besides `command`: `path`, the location under `/memories`, and `file_text`, the full contents.

```json
{
  "command": "create",
  "path": "/memories/notes.txt",
  "file_text": "Meeting notes:\n- Discussed project timeline\n"
}
```

The memory tool is client-side, so your handler does the write and answers in a `tool_result` block. On success, the recommended reply is `"File created successfully at: {path}"`, with the real path filled in.